**The Plugins card in Claude Tag**

The **Plugins** card sits on the **Tools and access** tab of the Configure page, the claude.ai page for tailoring Claude's behavior in one Slack channel. It lists the plugins the channel has. You can also add plugins from the card, with one exception: an admin may have restricted editing to admins, which removes that ability for members.